**Which ID field to use when replying to a Managed Agents tool call**

A raw HTTP client replying to a tool call in the Claude Managed Agents beta (`managed-agents-2026-04-01`) has to reference that call with an ID such as `sevt_abc123`. The field name depends on the kind of reply, not on the kind of tool. Approving or refusing a paused call, a custom tool's call included, is a `user.tool_confirmation` event and uses `tool_use_id`. Handing back the output of a custom tool that the client ran is a `user.custom_tool_result` event and uses `custom_tool_use_id`.